A WebSocket server is a remote MCP (Model Context Protocol) server type in Claude Code that holds a persistent bidirectional connection. It isn't the right pick in three cases: when you need OAuth, when you need the `claude mcp add --transport` flag, and when you need MCP events. Use an HTTP server for any of those. WebSocket servers are configured in `.mcp.json` or with `claude mcp add-json`, because `--transport` doesn't accept `ws`.